**Results that follow a response with no content**

A planetarium's show-building agent marks a dome sequence as started, gets back a response with nothing in it, and later has the finished sequence to deliver. In a loop for async tools on the Messages API, an empty response stays out of `messages`. The last message is therefore still the `user` message of results, and the new results join it. Anthropic's Python loop pops that message and rebuilds it:

```python
if last_results:
    messages.pop()
for result in results:
    last_results[result["tool_use_id"]] = result
messages.append({"role": "user", "content": list(last_results.values())})
```

`last_results` maps `tool_use` ids to the results in that message, and it's cleared whenever a non-empty response is stored. A call's newer result overwrites its older one. That's correct when a final result follows a first `"running"` result. Progress updates need different rules, since an update has the same `status` as a first running result.